With manual credential provisioning, a developer testing MCP tunnels on Claude Platform (research preview) copies the tunnel's domain and token out of the Claude Console and uploads a CA certificate by hand. The MCP tunnels quickstart works this way. One setting at tunnel creation has to match that approach: when the new tunnel is being named in the Console, the option to keep turned off is **Set up programmatic access**.